**Do I have to strip old thinking blocks out of the history before each Claude API call?**

No. Thinking blocks are the parts of a response that carry Claude's reasoning, and when you send them back to the Claude API, the model you're calling decides which ones remain in the context. You can pass them along without pruning anything by hand.

Each model has a default: Claude Opus 5.5, for example, keeps thinking from every earlier turn, while Claude Haiku 4.5 keeps only the turn in progress. If the default doesn't suit your application, use thinking block clearing, which can override it in either direction. That clearing feature applies to progress updates as well as to thinking.